On the outer `BatchCreateParams` builder of the Claude Java SDK, `addBeta` turns on a beta feature for a Message Batch, a job of Messages API requests processed asynchronously. It does not go on `BatchCreateParams.Request.Params`, the builder for a single request's model, token limit and messages. The params class comes from the beta package, and the batch is sent through `client.beta().messages().batches()`.

```java
import com.anthropic.models.beta.messages.batches.BatchCreateParams;

BatchCreateParams params = BatchCreateParams.builder()
    .addBeta(betaName) // outer builder
    .addRequest(request)
    .build();
```